An administrator mapping where uploads get screened shouldn't assume that every Claude product consults the organization's AI security server. Screening is absent or inconsistent in Claude in Chrome, Claude Tag, the Files API, Cowork, Claude Code and the new version of projects. The same goes for cloud sessions, even one that began as a chat. All of these fall outside the chats and projects that Inference hooks file checks, a beta for Claude Enterprise organizations, are built around.